**Where does Pratham's co-founder see the Anytime Testing Machine going in the long run?**

Madhav Chavan, Pratham's co-founder, regards assessment as a starting point. He envisions a system in which students can eventually be tested on any topic, not only what the curriculum prescribes, and receive a credential for what they actually know.

On AI itself, he said: "AI tools like Claude give us a way to reimagine learning for students who do not have access to advanced educational resources." On the Anytime Testing Machine (ATM), Pratham's Claude-powered practice assessment system, he added: "In addition to providing personalized support to understand the textbook, the ATM innovation will help children verify and authenticate their knowledge beyond the textbooks."